**Q: Does Claude Managed Agents have its own storage location setting, or does it inherit one from somewhere?**

It follows the workspace. Claude Managed Agents respects the workspace geo configured in the Claude Console. Workspace geo is the setting that controls where data is stored at rest and where endpoint processing, such as code execution, occurs. It's chosen when a workspace is created, can't be changed later, and currently offers only `"us"`.

On Claude Platform on AWS there is nothing to choose: workspace geo is not configurable, and Managed Agents sessions there run with workspace geo `"us"`.

Don't confuse this with `inference_geo` in an agent's model configuration. That pin selects the geography serving model requests and is independent of workspace geo.